**Who can use this plugin right now?**

*A manager asked me which teams have our sales plugin. It's organization-owned, Claude Enterprise. Is there a call for that?*

Yes: `GET /v1/organizations/plugins/{plugin_id}/installation_settings` in the Plugins API, with an Enterprise Admin API key holding `read:plugins`. It lists each group's setting plus the plugin's own organization-wide setting, newest `created_at` first. The organization-wide entry is absent while the plugin inherits its marketplace's default. To narrow the list, filter by `target_type`, either `organization` or `rbac_group`. The Anthropic Python SDK fetches more pages as you iterate:

```python
client = anthropic.Anthropic()
plugin_id = "plugin_01Hq3vX8kZcN2mB7pR4tY9wL"

for setting in client.organization.plugins.installation_settings.list(plugin_id):
    print(f"{setting.plugin_id}: {setting.installation_preference}")
```